Two required numeric inputs, `a` and `b`, can be described for Claude in plain JSON Schema, with the sum returned as a string:

```typescript
const calculateSumTool = betaTool({
  name: "calculate_sum",
  description: "Add two numbers together",
  inputSchema: {
    type: "object",
    properties: { a: { type: "number" }, b: { type: "number" } },
    required: ["a", "b"]
  },
  run: async (input) => String(input.a + input.b)
});
```

The schema lists both fields as required numbers, yet nothing validates Claude's `input` against it at runtime. Validation, if needed, goes in `run`. The wrapper shown is `betaTool()`, imported from `@anthropic-ai/sdk/helpers/beta/json-schema` in the Anthropic TypeScript SDK for use with the beta tool runner.